**Debugging a Claude Code keybinding that does nothing**

*I edited `~/.claude/keybindings.json` and my shortcut isn't working. Does Claude Code check the file anywhere?*

It does. Claude Code validates your keybindings and records warnings in the debug log; launch it with `--debug` to see the details. Seven kinds of problem produce a warning:

- The JSON is invalid.
- A modifier is misspelled, as in `ctl+k`.
- A key string has a space beside `+`, as in `ctrl+ k`.
- A context name is invalid.
- An action name is unknown.
- A binding conflicts with a reserved shortcut, such as Ctrl+C.
- The same context contains duplicate bindings.

After you fix the file, Claude Code detects the change and applies it without a restart.